A librarian at a museum, about to connect Claude to the institution's file space, wants to know which operations it offers for locating and opening documents. The museum uses Voltn, a European file sharing and collaboration platform, and the Voltn connector's marketplace listing names its tools, the individual operations Claude can call. Those for finding, browsing and reading content include:

```
search
browse_folder
list_roots
recent_files
resolve_path
get_path
file_info
read_file
download_file
get_download_url
```

These sit alongside the listing's description of finding documents by name, full text or meaning and of reading and summarizing Word, PDF and text documents. The librarian does not need to type the tool names; the listing describes working with documents in natural language.